The complete parsing example in the plugin-settings skill of Anthropic's plugin-dev toolkit pairs each field extracted from a Claude Code plugin's settings frontmatter with a fallback written in bash default expansion. Each of these lines sits directly after the extraction of its field:

```bash
ENABLED=${ENABLED:-true}
MODE=${MODE:-standard}
MAX_SIZE=${MAX_SIZE:-1000000}
```

If the extracted value is empty, the variable takes the default written after `:-`.